**Super Teacher works with little kids. What is its stance on their data, and does moving faster with Claude cut into that?**

Founder Tim Novikoff stated the company's position in Anthropic's case study: "We take no risks with children, or their data and privacy." He does not describe speed as a trade against that position. Novikoff said Claude helps make Super Teacher's engineering team and lesson creators more productive without compromising the company's commitment to safety and quality. The case study also reports that the elementary school tutoring platform maintains over 1,000 lessons while adhering to strict safety standards.